**`gh auth login` and `gh auth setup-git` for a private Claude Code marketplace**

These two `gh` CLI commands, run in this order, store a GitHub credential that Claude Code's background auto-update can use:

```bash
gh auth login
gh auth setup-git
```

Background auto-update refreshes plugin marketplaces unattended and never prompts. To keep a private marketplace current, a user signs in to the git credential helper first, so that the helper holds a credential for the host. The commands above are the way to do that for GitHub.